Insufficient safety measures for younger students are the reason, in Anthropic's account, that a K-12 learning assistant moved from one of OpenAI's GPT models to Claude. The GPT model had been in place since launch, and the gap was discovered soon afterward. Claude offered a compliant solution, standing out for a robust focus on safety and for Anthropic's readiness to engage on education use cases. The assistant that made this switch is RileyBot.